**Q: One helper function in our codebase sets how hard the model thinks, and it has to work for both Haiku versions. Can they share the same parameters?**

They can't, so branch on the model. Claude Haiku 4.5 uses manual extended thinking, which you control with `budget_tokens`, and it has no `effort` parameter at all.

Claude Haiku 5.5 works the other way around. It supports adaptive thinking only, and it takes `effort` at levels from `low` through `max`, with `medium` as the default. Sending `budget_tokens` to Claude Haiku 5.5 returns a 400 error.

In practice, the helper should set `budget_tokens` and omit `effort` for Claude Haiku 4.5, and set `effort` (or accept the `medium` default) with no `budget_tokens` for Claude Haiku 5.5.